Listing a Slack workspace's Claude Tag channels with the Anthropic Terraform provider retrieves every channel unless a cap is given. A configuration that needs only some of them can set an upper bound on how many are fetched into `items`. On the `anthropic_beta_claude_tag_slack_channels` data source, that bound is the optional `max_items` argument, a Number. Writing 0 has the same effect as omitting the argument: everything is fetched.

```hcl
data "anthropic_beta_claude_tag_slack_channels" "all" {
  slack_workspace_id = "T0123ABCD"
  max_items          = 0 # fetches all items
}
```